A solutions engineer demonstrating the road trip planner from anthropics/claude-quickstarts switches models in the header and gets a skeptical question: is the label showing what the session really uses, or just what was clicked? It shows the real value. The picker displays `session.agent.model` from the API response, never client state, so a per-session override made with `agent_with_overrides` is visible as the resolved snapshot. The quickstart's CLAUDE.md says that without this the demo proves nothing. The choice is also validated: the server checks the `model` override against the list in `src/lib/models.ts`. The picker and the check share that one list, so the models offered in the header are the same ones the server accepts.